When one Claude reply holds both an explanation and runnable code, the program receiving it needs a way to tell them apart. One approach has two halves: the prompt requests a delimiter, and the program parses for it afterward. The Claude Cookbook's March 13, 2024 Python recipe "Using Haiku as a sub-agent" does this with Claude Opus 5.5, whose prompt contains the sentence:

```text
Enclose the code within <code> tags.
```

Parsing afterward looks for the opening `<code>` tag and the closing `</code>` tag to separate the model-written matplotlib code from the prose.